# Checklist: will this action erase my Claude for iOS widget's entries?

Use this before you edit a custom widget (one Claude made in a chat; beta on Pro, Max, and Ultra plans, iPhone and iPad) or alter your account setup. "Entries" means the counts, streaks, lists, and other things you put into the widget.

**1. Are you asking Claude for a change?**
Look at what the change does to the widget's access and sources. Adding a site or more access wipes the entries. Taking away a connected app, your location, Claude, or content from a scheduled task or a chat wipes them too. A habit tracker that you ask to start reading an outside website, for example, loses its streak.

**2. Are you touching a connected app?**
Entries are lost when you disconnect or turn off an app the widget uses, or take back the widget's access to it. For an app used by the widget's scheduled task, the loss happens if Claude listed that app in the widget.

**3. Are you switching to another account or organization?**
Ask whether the widget uses a connected app or your location, or gets content from a scheduled task or a chat. If any of these is true, the switch erases its entries. If none is, the entries are kept until you switch back.

**4. Are you signing out, reinstalling, or changing devices?**
The widget itself survives and comes back when you open the Claude app after signing in again, reinstalling, or moving to the new device. The entries do not come back. Be ready to place the widget on the Home Screen again and to tap "Allow" again, since either may be needed.